**Q: Does it have to be our Primary Owner who opens the tunnel page for a Claude Enterprise MCP tunnel repair? She's out for two weeks.**

No. Either Owner role works, so an Owner or the Primary Owner can do it. In claude.ai, that person goes to **Organization settings > Tunnels** (https://claude.ai/admin-settings/tunnels) and opens the tunnel's page from there.

Before you pull someone in, confirm that the repair is called for. Running setup again and revoking a certificate authority (CA) are things to do only when a documented step or fix sends you to them. If the tunnel is a research preview tunnel (a **Beta** badge, a **Beta token**, or no **Connect tokens** section on its page), the repair instructions apply only on release 3.0.0 or later.